At the end of a long shift, an incident commander named Dele has to pass an open problem to the next person, tell stakeholders what is going on, and later produce a written review. Most of what he needs is already scattered through the chat conversation about the incident.

Anthropic's description of its webinar "Claude Tag on-call" speaks to this. Claude Tag is Claude working in a Slack channel as a teammate, with people approving every action. According to the description, handoffs, incident summaries and postmortem drafts come out of the Slack thread in which Claude Tag works. Those three documents match Dele's three jobs: the handoff for the next responder, the summary of the incident, and the postmortem draft for the review. The webinar, scheduled for Oct 15, 2026, listed how these come out of the thread among its topics.